Streamable HTTP is the MCP transport (a way for an app and an MCP server to exchange messages) that uses a URL. You start the MCP server yourself, and an app such as Claude Code connects to it at that URL. Who can use the server depends on where it runs. On your own computer, it is still only for you. On a hosting service, many people can use it.